**Q: I'm writing my first MCP server in Python and don't know how to lay out the file. Is there a reference layout I can follow?**

Anthropic's anthropics/skills repository has one. The Python MCP (Model Context Protocol) Server Implementation Guide, at `skills/mcp-builder/reference/python_mcp_server.md`, includes a complete single-file server built on FastMCP, the high-level framework in the MCP Python SDK. Its parts come in this order:

1. Imports
2. Server creation: `mcp = FastMCP("example_mcp")`
3. Constants such as `API_BASE_URL`
4. Enums
5. Pydantic input models
6. Shared utility functions
7. Tool definitions
8. The entry point

```python
if __name__ == "__main__":
    mcp.run()
```

The "Example" service and its URL, `https://api.example.com/v1`, are placeholders, so you replace them with the service you are integrating.